**The minimal `plugin.json` for a Claude Code plugin**

The minimal `plugin.json` manifest, the bare minimum for a working Claude Code plugin, contains a single field: `name`.

```json
{
  "name": "hello-world"
}
```

No component paths are declared in it, so the plugin relies entirely on default directory discovery, in which Claude Code scans standard locations such as `./commands/`, `./agents/` and `./skills/` for components.